**Q: I assumed phrases like "enterprise-grade security" and "HIPAA compliant" were harmless marketing gloss. Does the claude-for-legal marketing skill let them through?**

No. The marketing-claims-review skill in the product-legal plugin of Anthropic's claude-for-legal repository files both under specific factual claims, meaning measurable, specific statements that a reasonable person might rely on.

For "Enterprise-grade security", the skill asks what the phrase means, for example whether it refers to SOC 2. Its note reads: "Spell it out or it's a promise".

"HIPAA compliant" is described as a contractual promise. The substantiation to look for is that a BAA (business associate agreement) is available and that the product is actually configured for compliance.